Partway through a conversation in the Claude app, you may want a different Claude model, a more or less thorough answer, or thinking switched on or off. There is no need to start a new chat for that, because all three adjustments are allowed mid-conversation. Whatever you select applies from the next reply that Claude writes. The control for model, effort and thinking is a single one: the model menu, located beside the send button.